**A fast descent through the model tiers**

Take a Claude app that classifies long documents in a single call and scores about the same at any effort level. Its bill depends chiefly on the price per token. In a cost search over model tiers and effort levels, the staircase walk should drop down the tiers quickly for such an app, even though it starts from the same top-left cell as any other workload. Input-heavy, single-shot, effort-flat workloads like this one form what the search calls the exception class.